The values `2026-10-21` and `dreaming-2026-04-21` appear in every documented example of canceling a dream, the memory-reorganizing job of the Claude API's research-preview Dreams API. The first is sent in `anthropic-version`, an optional string header, and the second in `anthropic-beta`, an optional array of beta names. A third optional string header, `anthropic-workspace-id`, completes the set that `POST /v1/dreams/{dream_id}/cancel` accepts.